**The cloud account behind a federated call in Anthropic's Compliance review API**

Messages in Anthropic's beta Compliance review API are attributed to actors, and one kind of actor is the federated actor. The cloud account from which such an actor made its call is described in one of two ways:

- `BetaComplianceReviewAWSProvider`
- `BetaComplianceReviewGCPProvider`

These AWS and GCP variants together make up a single union type, whose name is `BetaComplianceReviewFederatedActorProvider`.